The brand-guidelines skill in anthropics/skills applies Anthropic's colors as RGB values, and it does so through the `RGBColor` class of python-pptx. The skill gives precise brand matching as the purpose of using RGB values, and it states that its color application maintains color fidelity across different systems. These points appear under "Color Application" in the technical details of `skills/brand-guidelines/SKILL.md`.